At his office computer, an accountant wants to talk through a spreadsheet problem with Claude, and he would like the conversation to happen in his first language. He has Claude open in a browser and cannot find where to change the language it uses for spoken conversation.

The feature he is using is voice mode, which lets a person talk with Claude. Anthropic's Claude changelog entry of December 17, 2026 gives the path for picking the voice mode language on the web or in Claude Desktop: Settings > Capabilities > Voice > Spoken language. It also gives an alternative path, Settings > General > Voice > Language. Both apply to the web and to Claude Desktop alike, so the accountant follows the same steps if he later moves from the browser to the desktop app. As of that entry, voice mode in languages other than English was in beta on all plans.